**Q: A colleague told me that whatever we put into Claude gets used to train Anthropic's models. We're on the Team plan. True?**

Not by default. Under Anthropic's commercial terms, customer content on Claude Team and Enterprise plans is not used to train Anthropic's models by default. That statement is specific to those two plans. Model training is a separate question from who on your own team can see material. If you share a Claude project, such as one holding your NDA playbook, everyone you share it with can open its files, so attach counterparty drafts to individual chats instead of adding them to the project.